**Q: I run IT for a small school district. The superintendent wants every teacher on Claude under one roof. What kind of account do we set up, and who does it?**

For a school-wide or district-wide rollout of Claude for Teachers, you create a free Claude Enterprise organization for your teachers. An authorized administrator does the setup, such as a district technology leader or a member of school IT staff. The role probably fits you, provided you are authorized to set up technology for the district. Claude for Teachers is free for verified US K-12 educators through July 30, 2028, and that includes educators who get access through a school or district organization.